**Structured outputs and data retention**

Structured outputs in the Claude Messages API cache only the JSON schema, for up to 24 hours since its last use. Prompts and Claude's outputs are not stored. The feature is eligible for HIPAA readiness and is "Yes (qualified)" for zero data retention (Legacy ZDR and the beta Enterprise Frontier Safeguards ZDR), a rating for features that briefly retain a bounded technical artifact. Strict tool use, set with `strict: true` on tools, is covered too because it uses the same grammar pipeline.